Two pods in one cluster, one pod in another, and a spare virtual machine: that's the layout a developer at a secondhand-clothing marketplace drew for the software connecting Claude to the catalog tools. Each location looks modest when viewed alone.

A Claude Enterprise MCP tunnel adds them together. Every pod or host running the tunnel stack is one tunnel client, so the drawing has four. Four at a time is the maximum, and it leaves no margin, because a change can add a client. With more than 4, the failure may be delayed: a tunnel client can connect successfully at first and then be refused at a later reconnection.

The working ceiling is three tunnel clients in total, counted across all clusters and hosts. Dropping the spare virtual machine or one pod brings the layout down to three.